**Why the extension directory disappeared from Claude Desktop**

Members of an organization can lose sight of the extension directory in Claude Desktop in two ways. The "Show extension directory" switch controls it directly, and choosing "Block all desktop extensions" hides the directory too. Either action changes the same underlying setting, which the Compliance API activity feed (`GET /v1/compliance/activities`) reports as true when it hides the directory and as false or null when it does not. That update has the type `claude_desktop_extension_directory_hidden`, and its object name is `ClaudeDesktopExtensionDirectoryHidden`.